A screenwriting tool keeps one long conversation per script, and different writers started theirs on different models. The team wants to continue all of them on Claude Sonnet 5.6 and asks which ones will keep the model's earlier thinking about plot and character.

The answer depends on which model produced the thinking blocks, the parts of a response that hold reasoning. Claude Sonnet 5.6 reads thinking blocks from these models:

- Claude Sonnet 5.5
- Claude Opus 5.5
- Claude Opus 5

A script conversation that moves to Claude Sonnet 5.6 from any of the three keeps its reasoning. The exception to plan for is Claude Opus 5.6: a conversation that moves from Claude Opus 5.6 to Claude Sonnet 5.6 does not keep its reasoning, even though the two share a version number.